**If I add coverage for many eval dimensions in a single round, I lose track of which edit helped. Why is that acceptable?**

Because attribution isn't what a breadth pass is after. In hill-climbing a Claude-powered app on an eval, a breadth pass applies minimal coverage for many small, uncovered failure dimensions at once, and it breaks the one-change-per-round rule on purpose. Three things justify the exception. The dimensions are independent of each other. The question being asked is coverage, not which edit deserves credit. And no single dimension would move the score enough to measure on its own, since each accounts for two failures or fewer. The exception belongs to that long-tail situation; ordinary rounds still make one change, so you know which change produced which effect.